A person who opens Claude and doesn't see their earlier Claude Science work hasn't lost it through the closure of the standalone app. Nothing transfers by itself from the Claude Science desktop app, so the work appears in Claude only after it is added, which is done at claude.ai/move-claude-science. The app's closure doesn't delete what was saved in it.